# Briefing: Code with Claude: Extended Tokyo

**The event.** Anthropic scheduled Code with Claude: Extended Tokyo for 11 June 2026, in Tokyo. It was a second event, added to Code with Claude and intended just for independent developers and early-stage founders. Anthropic announced three kinds of content: founder stories, builder deep-dives, and laptops-open workshops from its Applied AI team.

**The reason for it.** According to Anthropic, demand to attend Code with Claude in person far exceeded its expectations. The company said that it added the second day so that more people could have access to the event experience.

**Admission.** Attending in person was free of charge. Space was limited, however, and Anthropic said that, given the demand for in-person attendance at Code with Claude, invites to Extended were made to existing applicants.

**The program.** Sessions were arranged in three tracks: a Founder stage, a Builder stage and Workshops. Several of the Founder and Builder stage sessions were marked as presented in Japanese. The published schedule opened with check-in and breakfast from 08:30 to 09:30. A community general session followed on the Founder stage from 09:30 to 09:45, with Boris Cherny, Anthropic's Head of Claude Code, as the listed speaker. Lunch was set for 11:45 to 13:30, and a closing reception from 15:45 to 18:00 ended the day.